**Lab notebook: a tiny prototype that never reads from the cache (Python SDK)**

*Setup.* I am trying prompt caching on the Claude API with `claude-opus-5-6` and a one-line system prompt. Cache diagnostics, which compares a request with an earlier one, is switched on through the `diagnostics` argument.

```python
client = anthropic.Anthropic()
messages, prev_id = [], None

for text in ["Name a fruit.", "Name another."]:
    messages.append({"role": "user", "content": text})
    response = client.beta.messages.create(
        model="claude-opus-5-6",
        max_tokens=1024,
        cache_control={"type": "ephemeral"},
        system="You are terse.",
        messages=messages,
        diagnostics={"previous_message_id": prev_id},
    )
    print(response.diagnostics, response.usage.cache_read_input_tokens)
    messages.append({"role": "assistant", "content": response.content})
    prev_id = response.id
```

*Turn 1.* `diagnostics` was `null` and reads were zero. Neither value tells me anything. With `previous_message_id: null` the field is `null` every time, and a first turn normally writes to the cache instead of reading from it.

*Turn 2.* The same two values appeared, but this turn passed a real `id` and the comparison completed, so now they can be read together. I had assumed that `null` meant a hit. It does not: `diagnostics` covers whether my request changed, while `usage.cache_read_input_tokens` covers whether the cache was hit.

*Interpretation.* Low or zero reads split two ways. A `*_changed` type such as `system_changed` would have meant that my request changed and that I should repair whatever `type` points to. A `null` means the requests match but there was no entry to read. That has two causes: the entry expired, or the prompt falls below the minimum cacheable length.

*Next step.* My calls ran back to back and the prompt is only a few words long, so length is the first thing to check.